A ceramicist who sells online gave a customer their money back for a cracked vase, and now a minus figure sits in her PayPal report with no matching deposit in QuickBooks. She wonders whether something went missing. The gotchas reference of the month-end-prep skill, in Anthropic's small-business plugin, explains that a PayPal refund appears as a negative transaction in the settlement report and should match a QuickBooks credit memo, not a deposit.

Its Bad example flags a PayPal outflow of –USD 89.00 on March 18 as a "Possible missing transaction" because no QuickBooks deposit matches it. That amount is a refund to a customer. Treating it as an unmatched outflow wrongly marks a legitimate refund as a problem. The ceramicist should look for her minus figure among the credit memos in QuickBooks.